A team that already keeps `CLAUDE.md` instructions, rules, skills, or hooks on disk for Claude Code can load those same files into a programmatic agent. The product that allows this is the Claude Agent SDK. It is built on the same foundation as Claude Code, so the features that Claude Code reads from the filesystem are also available to agents written with the SDK in Python or TypeScript.